A report that mixes paragraphs with visual material needs both parts examined to be understood. The Claude API began handling such files on November 1, 2024, at first only with the new Claude Sonnet 3.5, and every Claude Sonnet 3.5 model followed on November 13, 2024. No beta header was needed from December 17, 2024, onward. This capability for analyzing text and visual content in PDF files goes by the name PDF support.